Priya, a solutions architect at a logistics firm, is drawing a diagram of how staff will ask Claude about their mail and calendars. She needs to know which machine talks to Microsoft and where the results end up.

With the local Microsoft 365 connector in Claude Desktop on 3P, the path is short. Claude Desktop runs a Microsoft 365 server as a local process on each user's device. The user signs in to Microsoft Entra on that device, and the server calls Microsoft Graph directly from it. No Microsoft 365 data or tokens pass through Anthropic's infrastructure.

Her diagram still needs one more arrow. Anything Claude reads through the connector becomes part of the conversation, and the conversation goes to the organization's inference provider.